`output_config` carries the effort setting in a Messages API call made with the Anthropic Python SDK. Effort is the main speed and cost control for Claude Haiku 5.5, and `low` is its fastest, cheapest level. This time-sensitive request asks for only two sentences, yet `max_tokens` is 1024, which leaves room for thinking.

```python
message = anthropic.Anthropic().messages.create(
    model="claude-haiku-5-5",
    max_tokens=1024,
    output_config={"effort": "low"},
    messages=[
        {
            "role": "user",
            "content": "Summarize this customer feedback in 2 sentences: [feedback text]",
        }
    ],
)
```